The ncr-writeup skill in Anthropic's Claude for Manufacturing plugin has a procedure for subjective findings, such as "The surface looks wrong," "It sounded rough," or "The colour is off." It regards these as real observations that are often correct, because an experienced inspector's eye is genuine evidence. Claude is told to capture the finding as observed, set `is_subjective: true`, and say explicitly that no measurable requirement was cited.